**Should I make one giant Claude Security Project for the company, or one per repo?**

Neither; aim for one Project per service or team. That keeps findings attributable, and reviewers don't have to sift through results that belong to somebody else. Splitting strictly by repository has a cost as well: repositories that work together, such as a backend and its client app, belong in the same Project so that Claude can trace issues from one to the other. Remember the ceiling of eight repositories per Project, from GitHub or other Git providers. Claude Security is in beta and available to Claude Enterprise accounts.